**Our runbook's rollback line for a failed chart install is `helm uninstall`. Is that okay to keep in the section on reinstalling the Managed Agents sandbox chart?**

Remove it from that section. When a reinstall of the self-hosted Claude Managed Agents sandbox chart fails on GKE, `helm uninstall` deletes the sandboxes' network policies, which the reinstall procedure otherwise keeps. The runbook should say to fix the cause of the failure and then repeat the full step, using the environment's own names and options:

```bash
kubectl -n cma delete sandboxtemplates,sandboxwarmpools --all
kubectl -n cma delete secret -l owner=helm,name=cma
helm install cma kubernetes/chart --namespace cma -f cma-values.yaml --wait
kubectl -n cma rollout restart deployment
```

If only `.spec.replicas` conflicts, add `--force-conflicts` to `helm install` on the retry.